**One employee, three subsidiaries**

A restaurant group has a separate Claude Enterprise organization for each of its three brands. A developer signs an analyst out through the first brand's organization, then learns that an app the analyst authorized under the second brand still has access.

The beta Admin API request `POST /v1/organizations/users/{user_id}/sign_out` ends only the OAuth tokens issued for the calling organization. To end tokens for other organizations, the developer sends the request once in each organization, using that organization's own `write:members` key and the header `anthropic-beta: admin-user-sign-out-2026-10-08`. The path stays the same, because a person has the same `id` in every organization. An ID such as `user_01AbCdEfGhIjKlMnOpQrSt` can be reused across all three calls.

One category remains out of reach. OAuth tokens issued to the person's account, and not to an organization, keep working, and this request can't end them.